Claude API thinking blocks carry a condensed account of Claude's reasoning rather than a transcript of it. Thinking is the work Claude does before it answers. A different model reads that full thinking and writes the summary that appears as the block's text. The key ideas are kept in the summary, but the wording should not be treated as the exact text that Claude produced while it worked through the problem.